Half of the monthly report for a karaoke-lyrics app came together quickly: token usage arrives from the usage endpoint of the legacy Usage and Cost API. The other half, spending, doesn't, and the developer suspects a mistake in the request to `/v1/organizations/cost_report`.

The app runs on Claude Models on Google Cloud (Anthropic managed), and that explains the gap. Only the usage endpoint of the Usage and Cost API is available on this platform, so rewriting the cost request won't help. Cost data has two other homes there. For an automated report, the developer uses the Usage and Cost Analytics API, which is in beta and reports both usage and cost. For a number to read by hand, the Cost page in the Claude Console has the cost data.